The Zoom plugin's Meeting SDK bot authentication guide, kept in Anthropic's knowledge-work-plugins repository, states that starting February 23, 2026, a Zoom Meeting SDK app or bot needs either an OBF token or a ZAK token to join external meetings. An OBF (On-Behalf-Of) token ties the bot to a specific user present in the meeting, while a ZAK (Zoom Access Key) token authenticates it as a Zoom user. The guide warns that the `zak` and `obfToken` join fields are mutually exclusive, so only one is used. The JWT signature that authenticates the app to the SDK is still needed for every join.